**Q: My checklist for changing the agent identity signing key in self-hosted Claude Managed Agents only lists MCP servers and gateways. We've since added workload authorization grants. Is the list still complete?**

It's missing two kinds of entry. With workload authorization grants, each authorization server counts as a receiver, that is, a party that needs your current public keys. The client registration for each `client_id` setting counts as one too. This holds for a planned key change and for a leak.

Send each key set that you publish to every authorization server's administrator. In a planned change, these receivers are among those that must have the new key before your servers sign with it.